**Is there an `add_tools` or `remove_tools` request parameter I'm missing?**

*I enabled the Claude API beta for changing tools mid-conversation and went hunting for a top-level field.*

The changes live in the message history instead. Both operations are content blocks, `tool_addition` and `tool_removal`, placed on a `{"role": "system", ...}` message that you append to `messages[]`. In Python:

```python
messages.append({"role": "system", "content": [
    {"type": "tool_removal", "tool": {"type": "tool_reference", "name": "send_email"}},
]})
```

A removal must sit immediately before an assistant message or be last in `messages`; a tool added by reference must already be declared in `tools[]`. The SDKs type these blocks on `client.beta.messages`. The beta needs header `inline-tools-2026-09-15` or `mid-conversation-tool-changes-2026-07-01` (the only one on Bedrock Mantle and Vertex) and a supported model like Claude Opus 5.6, not Claude Sonnet 5.